**Configuring an arrangement versus being covered by it: the Claude Console**

The Claude Console plays two separate roles in data handling, and they are easy to confuse. It is a place where an organization can turn on a compliance arrangement, and it is also an interface where people work with Claude directly. The first role says nothing about the second.

Consider HIPAA readiness, the Claude API arrangement for organizations that handle protected health information (PHI). An eligible organization can read the Business Associate Agreement (BAA), execute it, and switch on HIPAA readiness from within the Claude Console. What becomes covered is the Claude API (`api.anthropic.com`), for features that Anthropic's feature eligibility table lists as eligible. Processing PHI through the Console interface itself remains outside HIPAA readiness.

Legacy zero data retention (Legacy ZDR) draws a similar line. This is the arrangement under which Anthropic does not keep prompts or responses at rest after the API response is returned, except where needed to comply with law or combat misuse. It covers no usage in the Claude Console, and playground is included in that exclusion. A prompt tested in playground is therefore outside Legacy ZDR even when the organization's eligible Messages API requests are inside it.

Moving the experiment to a personal Claude app does not bring it under the arrangement. The consumer plans, Claude Free, Pro, Max, and Ultra, are excluded from Legacy ZDR on every surface: the web app, the desktop app, the mobile apps, and Claude Code used on one of those plans.